`ci.yml` is the workflow in the anthropics/claude-code-action repository that runs the tests, the type check and the format check for Claude Code Action. The contributing guide describes it in its steps for pull requests from forks whose author has no write access. Once a maintainer approves the waiting workflows on such a pull request, GitHub gives these runs a read-only token and no secrets.